Before launch, Sam reviews how his booking-system integration checks who is calling it, and finds a secret key pasted straight into a source file. The security guidance in the mcp-builder skill's best practices reference, from Anthropic's anthropics/skills repository, covers two kinds of MCP server authentication. API keys belong in environment variables, never in code; the server should validate them on startup and give a clear error message when authentication fails. For OAuth, the reference says to use secure OAuth 2.1 with certificates from recognized authorities, to validate access tokens before processing requests, and to accept only tokens specifically intended for your server. Sam moves the key into an environment variable and adds a check that runs when the server starts.